**Q: I've run a few transformation programs. What did Cox Communications and Accenture nail down first, before they started shipping agents?**

They agreed on the operating model, meaning how execution would run between Cox's traditional IT teams and its new AI Center of Excellence. The June 29, 2026 Claude case study says this was settled before any product. Katherine Mohrig, who leads the Cox engagement at Accenture, stressed the level of detail it needed: "We had to make the operating model concrete, down to almost a task level, across the AI product development life cycle." She contrasted that with a "high level, directional hub-and-spoke" model.